An invoice-processing service sends supplier invoices to the Claude API and loads the results into an accounting database. Every record must be JSON with the same fields and types. So far the developer has relied on a long prompt paragraph describing the keys, plus a home-made loop that retries whenever a field is missing.

Claude Platform has a feature meant for this requirement: structured outputs. When the goal is JSON that follows a schema, a formal definition of fields and their types, structured outputs is recommended over prompting techniques such as describing the format in the prompt or prefilling (writing the opening of the `Assistant` turn).

The invoice records have a fixed shape, so they fit a schema well. The developer should define that shape as a schema and use structured outputs, on a model that supports the feature. Prompting techniques remain the option when more flexibility is needed than a schema allows.